A sensor manufacturer is updating certification wording across four hundred datasheet files. The run is too long for one context window, so old file reads must be dropped, yet at file 300 the agent still needs to know which sheets are finished and what changed.

Pair tool result clearing, a beta context editing strategy on the Claude API, with the memory tool. Claude can write details to memory files, such as a summary of completed changes, and look them up after the original results are cleared. In Python:

```python
response = client.beta.messages.create(
    model="claude-opus-5-6",
    max_tokens=4096,
    messages=[{"role": "user", "content": "Update the datasheets."}],
    tools=[{"type": "memory_20250818", "name": "memory"}],
    betas=["context-management-2025-06-27"],
    context_management={"edits": [{"type": "clear_tool_uses_20250919"}]},
)
```

The file-editing tools join the same `tools` list. On Claude Opus 5.6 and Claude Sonnet 5.6, the API sends no warning before clearing, so test whether the notes get saved in time.